How often requests follow a pause decides which prompt cache lifetime is cheaper on the Claude Platform. At one paused turn in twenty, Anthropic's tests showed little difference between the options. Double that rate, to one in ten, and the 5-minute default became 54% more expensive than the alternative. That alternative is the 1-hour cache duration. It costs nothing in answer quality, and in tests on earlier models it kept the cache warm across the pause.